The Salesforce, NetSuite and Workday plugins for Claude come with built-in skills for particular kinds of business work. When Anthropic announced Claude Sheets, Claude Whiteboards and the interactive connectors upgrade, it marked the Salesforce and Workday plugins as beta, while NetSuite's carried no such label. Anthropic says these plugins let sellers prep for a call, accountants analyze financial data, and HR teams handle time off and expenses.